Claude Opus 4.7, Sonnet 4.6 and Haiku 4.5 were the models AWS customers could use at the launch of a new Anthropic service on May 11, 2026. Anthropic added that future models would arrive there as they launch. The service, which pairs Claude Platform features with AWS authentication and billing, is the Claude Platform on AWS.